**To validate an MCP OAuth credential in Claude Managed Agents, is a `GET` on the credential what I want?**

A `GET` on that path is GetCredential, which gets the credential's metadata. Validation is a different operation called McpOauthValidate. It is a `POST` to the credential's path with the `/mcp_oauth_validate` suffix:

```
POST /v1/vaults/{vault_id}/credentials/{credential_id}/mcp_oauth_validate
x-api-key: <key>
anthropic-version: 2026-10-21
anthropic-beta: managed-agents-2026-04-01
```

The path takes two IDs: the vault, which is the container of Anthropic-managed secrets, and the credential inside it. McpOauthValidate is for MCP OAuth credentials, one of the three kinds of secret a vault stores alongside MCP static bearer tokens and `environment_variable` credentials. The last header is required because Managed Agents is in beta.